Two different crashes show up in a PHP pet-adoption matcher after its Claude SDK moves to API version `2026-10-21`. The text-only chat throws `UnhandledMatchError`, while the screen that sends a list of content blocks throws `TypeError`. The developer files them as separate bugs, but they share a cause.

Both screens call `with()` positionally in the old order, content first:

```php
MessageParam::with('Hello, Claude', 'user');
```

`role` is now the first parameter. With arguments in the old order, PHP throws `UnhandledMatchError`, and PHPStan gives no warning about that beforehand. The error is a `TypeError` when `content` is a list, or when `role` is an enum case.

Because a clean PHPStan run doesn't rule out such calls, the developer should search for positional `with()` calls by hand. Each can have its arguments swapped or be rewritten as `UserMessageParam::with('Hello, Claude')`.